**Worked example: following one API key through the Claude Compliance API**

An administrator wants the history of an API key used by a build pipeline and reads the activity feed of the Claude Compliance API, `GET /v1/compliance/activities`. The first matching record, abbreviated here, reports the key's creation:

```json
{
  "type": "platform_api_key_created",
  "api_key_id": "...",
  "principal_id": "svac_01HX...",
  "principal_type": "service_account",
  "scope": {"type": "organization"}
}
```

The type `platform_api_key_created` means that a key was created, and `api_key_id` is its tagged ID. The other three fields shown are optional.

This key is identity-linked, meaning that it acts as a particular identity. `principal_type` says what kind: "service_account" here, with "user" and "unspecified" as the other values. `principal_id` holds the tagged ID of that identity, "svac_01HX..." for a service account or "user_01HX..." for a user. A key that is not linked to an identity has neither field.

The `scope` value `{"type": "organization"}` shows that the key belongs to the whole organization, the form used for an identity-linked key without a workspace. A key that belongs to one workspace shows `{"type": "workspace", "workspace_id": "wrkspc_..."}`, and the ID is included even for the organization's default workspace. Activities recorded before `scope` was introduced may lack it.

A later record shows a rename:

```json
{
  "type": "platform_api_key_updated",
  "api_key_id": "...",
  "updates": [
    {"type": "name", "previous_value": "ci-key", "current_value": "build-pipeline"}
  ]
}
```

The matching `api_key_id` ties `platform_api_key_updated` to the same key. Each entry of the optional `updates` array names the changed field in `type` ("name", "status", "workspace" or "unspecified") and gives both values as strings.